**Anthropic PHP SDK 0.51.0: tool features and `with()` constructors**

`compactBeforeNextTurn()` was added to the tool runner in version 0.51.0 of the Anthropic PHP SDK, released on 2026-09-22. That version also gave discriminated unions (types whose variants are told apart by a tag field) static `with()` constructors. On the API side, it added support for inline tool definitions and MCP (Model Context Protocol) tool-list pinning (beta).